Scouts at a football club read player profiles that a Claude API tool compiles from match reports. They keep spotting lines such as "strong in the air" and spend hours searching the reports for a basis.

Verifying with citations helps, and it works in two ways. The first makes the response auditable: the prompt tells Claude to cite a quote and its source for each claim, so a scout can trace every line. The second happens after generation: Claude goes through its own response, looks for a supporting quote for every claim, and must retract any claim it can't support.

```text
<documents>
{{DOCUMENTS}}
</documents>

Write a profile of this player. Cite a quote and its source report for each claim. Then check each claim again, and retract any claim that has no supporting quote.
```

Both reduce hallucinations without eliminating them, so details behind a signing decision still need validation.